**A colleague told me the SAP Fiori connector for Claude only handles List Report pages. We want a Flexible Column layout in our next app, so is that off the table?**

Your colleague is mistaken. The SAP Fiori MCP Server, the connector in the Claude marketplace that generates and adapts SAP Fiori elements applications with AI coding assistants, supports three layouts. They are List Report, Object Page, and Flexible Column. Its marketplace listing states this directly: "Supports List Report, Object Page, and Flexible Column layouts." A Flexible Column layout is therefore among the supported options for your SAP Fiori elements app, alongside the List Report your colleague mentioned and the Object Page.